A user of Claude Chat or Cowork who wants a task to cost less can either accept a less capable model or keep the same model and have it do less work. Going from Opus to Sonnet is the first route, trading capability for a lower price per token. The second route preserves the chosen model's advanced judgment, reasoning and pattern recognition, and it is taken by lowering the effort setting.